Jonas maintains a build pipeline that calls `claude -p` hundreds of times a day for throwaway checks. Each run leaves a saved conversation file that nobody will reopen, and he has been deleting them afterwards with a shell script.

Claude Code can skip writing these transcripts, and it offers two controls with different scopes:

- **One non-interactive run:** pass the `--no-session-persistence` CLI flag together with `claude -p`.
- **Interactive, `-p`, and Agent SDK sessions:** set the `CLAUDE_CODE_SKIP_PROMPT_HISTORY` environment variable.

Jonas wants only particular pipeline steps to leave nothing behind, so the flag fits:

```bash
claude -p --no-session-persistence "check the changelog for typos"
```

If he later wants the build machine to stop writing transcripts for interactive and Agent SDK sessions as well, the environment variable is the right control, since the flag is for `claude -p` runs.